A math homework helper sends requests to Claude without any thinking setting. Its developer notices that when a declined request is handed to Claude Opus 4.8, the reply comes with no thinking at all.

This is how the beta refusal fallback middleware in the Claude SDKs treats an omitted field. The middleware retries a refused request on a model from its fallback list, starting from the original request. If that request leaves out `thinking`, the retry gets the fallback model's default, and the default on Claude Opus 4.8 is no thinking.

Stating the setting explicitly on the original request keeps thinking on:

```json
{"thinking": {"type": "adaptive"}}
```

A fallback entry that doesn't mention `thinking` then leaves the request's value in place, so the retry to Claude Opus 4.8 carries the adaptive setting.